After adding a reminder to request independent items together, the maker of a font-foundry site builder sees Claude Fable 5.1 ask for four files in one response. His Python handler was written for one request per reply and picks up only the first.

Batched tool calls arrive as multiple `tool_use` blocks in `response.content`. The client walks through all of them, reads arguments from `block.input`, and builds one `tool_result` per call. Setting `tool_use_id` to `block.id` ties each result to its call. All results travel in a single user message.

```python
tool_results = []
for block in response.content:
    if block.type == "tool_use":
        path = block.input.get("path")
        tool_results.append(
            {
                "type": "tool_result",
                "tool_use_id": block.id,
                "content": FILES[path],
            }
        )
messages.append({"role": "user", "content": tool_results})
```

`FILES` is his dictionary of file contents. A call that fails also gets a result, marked `"is_error": True`.